**We have several Anthropic organizations. Which is the right one to link our cloud account from?**

Your reason for linking in the Verification Portal decides it:

- **For a program:** link from the organization that has the program or is applying for it.
- **To send user profile IDs:** link from the organization that creates your user profiles.
- **For both reasons, with two different organizations involved:** ask your Anthropic account team which one to use.

Confirm the organization name at the bottom of the portal's sidebar before you continue. You can't move a linked AWS account, Google Cloud project, or Azure subscription to another organization yourself.